Otter serves sales teams by automatically analyzing sales calls according to established methodologies. The AI Meeting Assistant then syncs the resulting insights directly to CRMs (customer relationship management systems) such as Salesforce and HubSpot. Anthropic's case study says this automation keeps revenue teams aligned without manual documentation, and Otter's Director of Product Management, Richard Tasker, called it "a huge time saver."